# Practice problems: predicting Claude Tag request outcomes

These problems cover domain entries in the Claude Tag API (beta, Claude Enterprise organizations only), in an environment that Anthropic hosts. A Bundle holds allow entries, block entries and credentials. Agent Proxy searches four levels in order and stops at the first with a matching entry or credential:

1. Bundles on the Slack channel, including those that a claude.ai rule applies in many channels
2. Bundles on the channel's workspace
3. Bundles on your Slack defaults, which cover every workspace
4. Bundles attached more widely, such as to the organization

**Problem 1.** A workspace Bundle allows `GET` to `wiki.example.com`, and an organization Bundle blocks that host. No channel Bundle matches.
*Answer:* The `GET` goes through. The search ends at level 2, so the block is never reached.

**Problem 2.** One channel Bundle blocks `wiki.example.com`, and another on that channel holds a credential for it.
*Answer:* Refused. Within one level, a block overrides allow entries and credentials.

**Problem 3.** An organization-level allow entry lists only `GET` for `files.example.com`. Claude sends a `PUT` that matches nothing.
*Answer:* Refused. An allow entry at any level that limits a host to some methods or paths causes unmatched requests to that host to be refused.

**Problem 4.** The same `PUT`, but the only allow entry is a `GET` entry for `*`.
*Answer:* The environment's network access setting decides. Entries for `*`, and entries limited only by port, don't trigger that refusal.

Three exceptions can alter a prediction. A request let through by an allow entry usually still receives a matching credential from a wider level. Read-only entries can carry a priority that the API doesn't show. A channel with channel-only access can't use credentials from its workspace or any wider level.